A startup's only IT person has three requests: web lookups for researchers, mailbox access for sales, and repository access for developers. He assumes each one needs a server address and an OAuth app.

Claude Desktop on 3P (third-party) includes bundled connectors. In a `managedMcpServers` entry, the `server` attribute names which one the entry turns on, and it is set instead of a transport. The value `microsoft365` appears as **Microsoft 365** in the in-app configuration window, and `websearch` appears as **Web search**.

Each built-in server has its own fields, so entries cannot simply be copied. The `microsoft365` entry requires `tenantId` and `clientId`, the OAuth app client ID. For GitHub, `clientId` is optional, because people can connect with their GitHub CLI sign-in instead. The developers can therefore connect without him supplying a client ID.